A team running a flaky-test investigator gets reports from many parallel helper agents and has an engineer recheck each one by hand. They want the second look automated.

The orchestration-mode example for the Claude API (Python SDK, `claude-opus-5-6`) does this in `run_workflow`, the function behind its application-defined Workflow tool. Two waves run on one thread pool: the first produces results, and the second produces a verdict for each.

```python
with concurrent.futures.ThreadPoolExecutor(max_workers=MAX_CONCURRENT) as pool:
    results = list(pool.map(run_one, subtasks))
    verify_prompts = [
        verify_prompt_for(task, result) for task, result in zip(subtasks, results)
    ]
    verdicts = list(pool.map(run_one, verify_prompts))
```

`verify_prompt_for` builds a prompt asking a subagent to refute a result. `run_one` runs a subagent, a small nested agent loop, through a journal: a local JSON file keyed by the SHA-256 of the prompt. Both waves share that path, so a rerun reuses recorded results and recorded verdicts whenever the prompt is identical.